Company-level and account-level data from Justworks has its own tools in Claude. Three of them name the company directly: `get_company`, `get_company_business_info` and `list_company_custom_fields`. Two more, `list_subscriptions` and `get_session`, name subscriptions and the session. These five are among the 24 tools of the Justworks Official MCP Server, which connects a Justworks account to Claude and appears in the Claude marketplace.